Three workspaces serve a car-rental company on Claude Platform on AWS: damage-report triage, a booking chat and fleet forecasting notes. The cloud engineer has two goals. She wants to manage the encryption keys herself, and she wants a record of access by Anthropic staff, which so far is on only for the booking chat.

The company is setting up Enterprise Frontier Safeguards (EFS), in beta for eligible organizations. On Claude Platform on AWS, customer-managed encryption keys are available with AWS KMS, so her keys belong there. Attaching a key is permanent and turns off some features, which she checks beforehand.

The record is Access Transparency, which logs access to your data by Anthropic personnel for everything it covers. On this platform it turns on for one workspace at a time, so each of the other two workspaces has to have it turned on separately.